Running a large batch job on Claude Platform leaves an application's Messages API rate limits untouched. Batch work is governed by its own constraints, namely a limit on the number of requests still in need of processing together with limits counted in HTTP requests. Both belong to the rate limits of the Message Batches API.